Three fresh tokens in a row have not helped a developer who is wiring a film studio's render queue to Claude. Each attempt ends in a 403, so the text next to the status needs a closer look.

During setup of an MCP tunnel in Claude Enterprise, the message after a 403 decides the fix:

- **`Permission denied`:** run setup with a new token. Either you stored another API key, or your plan or compliance configuration rules out tunnels.
- **`Tunnel management API is not enabled`:** contact your Anthropic account team.
- **Another message:** a new token doesn't help. Check each restriction that your organization uses, such as the IP allowlist and Tenant Restrictions, which have the same fixes as the `HTTP 403 Forbidden` error.

If the studio's log shows the third case, the developer corrects the restriction and runs setup again.